The payroll-prep skill in Anthropic's Small Business plugin tells Claude to include the count of open flags, the unresolved warnings on people's pay lines, in the approval question that ends the run sheet. The skill acknowledges that flags still open at this point are ones the owner chose to leave. Claude is told to say the count anyway, since this is the owner's last chance to change their mind before the sheet becomes a paycheck.